**Exactly which subagent events need an answer from my code?**

*I want a complete list before writing the handler for a Claude Managed Agents multiagent session.*

There are two situations, and both are cross-posted from the subagent's thread to the primary thread:

1. A tool call has paused for approval. That happens when the tool's permission is `always_ask`, or when it is `auto` and no determination was reached. You answer with `user.tool_confirmation`.
2. The subagent called a custom tool and needs its result from you. You answer with `user.custom_tool_result`.

One case looks similar but never reaches you there: a call that the server denies under `auto` is not cross-posted. Its event and the error tool result appear only on the subagent's own thread stream, and the subagent keeps running. Managed Agents is in beta.